**Finding when "Let Claude work across apps" was switched off**

*Our organization's "Let Claude work across apps" setting is off, and nobody remembers changing it. Is there a trace in the Claude Compliance API?*

Filter `GET /v1/compliance/activities` by the type `org_work_across_apps_disabled`. That activity, returned as an `OrgWorkAcrossAppsDisabled` object, records that the organization's "Let Claude work across apps" setting was turned off. It includes an `actor`, an optional `created_at`, and the optional, nullable booleans `previous_value` and `current_value`. Turning the setting on is logged under a different type, `org_work_across_apps_enabled`, so put both in `activity_types[]` if you want to see changes in either direction.